**Q: Say I look through all ten themes in theme-factory and none of them suits my landing page. Am I stuck choosing the closest one?**

No. For cases where none of the existing themes works for an artifact, Anthropic's theme-factory skill in the anthropics/skills repository tells Claude to create a custom theme. Claude is to generate one similar to the pre-set themes from the inputs you provide, using any basic description to choose appropriate colors and fonts. The new theme gets a name in a similar style to existing ones such as Ocean Depths or Arctic Frost, describing what its font and color combination represents. Claude is instructed to show the generated theme for review and verification first, and to apply it after that.